An authenticated principal is required for webhook subscriptions in SEP-3415, the Model Context Protocol (MCP) Events Extension (created 2026-10-05, status Final). The principal is the first element of the tuple that identifies a subscription, `(principal, delivery.url, name, arguments)`. Requiring authentication means that other tenants cannot guess that tuple. Without it, anyone could unsubscribe another tenant or rotate the secret on another tenant's subscription.